**Finding vectors and token counts in a Voyage AI HTTP response**

After calling `https://ai.mongodb.com/v1/embeddings`, the Voyage AI embeddings endpoint of the Atlas Embedding and Reranking API, code typically needs the vectors and the token count. The vectors are arrays of floats, each stored in the `embedding` field of an item in the `data` array, next to an `index` and the marker `"object": "embedding"`. Token usage is reported in `total_tokens`, nested under `usage`. To see which model is named in the reply, such as `voyage-4`, read `model`. The enclosing JSON object identifies itself with `"object": "list"`.